**Q: My role is Owner, not Primary Owner. Is that enough to manage MCP tunnels in Claude Enterprise? I can't find the page.**

Your role is enough. For Claude Enterprise MCP tunnels, which connect private Model Context Protocol servers to claude.ai, "Owner" means any member who holds either the Owner role or the Primary Owner role. Both see **Tunnels** in **Organization settings** after the organization has access.

If the page is missing for you, check whether Anthropic has turned tunnels on for your organization. That happens only through a request to your Anthropic account team. One exception runs the other way: organizations in the claude.ai research preview already have the page, yet they still need to ask for access before upgrading.